# The error envelope of the MCP Inspector CLI

A failed run of the MCP Inspector CLI reports its cause twice. The exit code places the failure in a stable class, which lets a script branch on the reason without scraping text. Alongside any non-zero exit, the CLI writes a single line of JSON to stderr, called the error envelope:

```json
{"error":{"code":"auth_required","message":"Unauthorized","status":401,"url":"https://api.example/mcp"}}
```

Since the envelope occupies one line, `2>&1 | tail -1 | jq .error` is enough to parse it.

Two fields are always present. `code` is a stable name for the failure, such as `usage`, `auth_required`, `unreachable`, `tool_is_error`, `no_app` or `schema_unportable`, with `error` as the catch-all. `message` accompanies it. Three more fields appear only when known: `cause` holds the underlying error (a DNS failure, for instance), `status` holds the HTTP status, and `url` holds the address. Secrets in a URL's query string are redacted.

Certain failures add structured fields, lifted out of `message` so that a script can test them directly:

| Envelope `code` | Extra fields |
| - | - |
| `server_error` | The server's `jsonRpcCode`, and `jsonRpcData` when the server sent it |
| `oauth_error` | The authorization server's `oauthError` and `oauthErrorDescription` |
| `rate_limited` | `method`, plus `retryAfter` and `retryAfterMs` |

The last row belongs to exit code `11`, which the CLI returns when the server answers HTTP 429. `retryAfter` reproduces the `Retry-After` header as the server sent it. The retry fields depend on the server having sent a header that parses, so a script should be ready for their absence.